Cleaning up after an accidental key change on Google Cloud Storage shouldn't include disabling the key you just moved away from. Any object written to your Enterprise Frontier Safeguards (beta) customer-owned bucket on Claude Platform during that period is still encrypted with it, even once the default key is back to the one from activation. For that reason, keep the interim key enabled.